New team members should learn two things when they join a project, in Anthropic's view: the codebase itself, and the way Claude Code should be used in that project's context. To cover the second, Anthropic advises adding an item to the developer onboarding checklist for reading and understanding the project's CLAUDE.md, the context file that Claude Code loads for new conversations. This practice is listed in the guide "Scaling agentic coding across your organization."